A company that uses Anthropic's API, or that is an enterprise customer, may wonder who a government would be pointed to when it seeks data on that company. In general the answer is the company itself, because Anthropic's usual response is to ask the requesting party to approach the customer first. This practice for API and enterprise customers is set out in Anthropic's policy for handling governmental requests for user information.